Checkpoint 1 is the calendar approval step in social-content-engine, a skill in Anthropic's small-business plugin (GitHub repository anthropics/knowledge-work-plugins). The skill's gotchas file, which lists its common failure modes, tells Claude to present the calendar table to the business owner first. Claude then waits for an explicit "looks good" before making a single Canva API call. The file lists skipping this step as a failure: Claude receives the brief, starts calling `POST /autofills` for all 12 posts, and shows designs before the owner has agreed on the schedule.